A personal finance blogger drafts her posts with Claude and keeps leaving the conversation to look up share prices, exchange rates and company figures on several websites. She wants one place that covers all of these markets from inside Claude.

Twelve Data is a connector listed in the Claude marketplace that fits this need. It gives Claude access to global financial market data through a single, AI-powered interface. The data includes real-time prices, 100+ technical indicators, and fundamentals for stocks, forex (currency pairs), crypto and ETFs (exchange-traded funds). One interface spans those four asset types, so she can ask about a stock and a currency pair through the same connector. To use it, she opens the Twelve Data listing in the Claude marketplace and selects "Add to Claude". A free API key is available at twelvedata.com, and real-time data is unlocked by the paid plans.